Developers who hand a model class to the helpers of the `anthropic` Python SDK can leave that argument as it is when moving from 0.x to 1.x, since `output_format=Model` did not change. Attention goes to calls that supply a raw dict, written `output_format={...}`. One search surfaces both kinds, and the value after the name separates them:

```bash
rg -n -F "output_format" src/
```